**Aiera plugin: trust warning on the marketplace listing**

The Aiera plugin's listing in the Claude marketplace carries a warning beneath its tool list: "Only use plugins from developers you trust. Anthropic does not control which tools developers make available and cannot verify that they will work as intended or that they won’t change." The warning accompanies a plugin that gives access to Aiera's financial data APIs through 18 tools.